**Exercise with solution: port an `ant` CLI request to cURL**

JSON outputs are the Claude API feature that makes Claude's response follow a schema. This command requests them through the `ant` CLI, which reads the request as YAML:

```bash
ant messages create <<'YAML'
model: claude-opus-5-6
max_tokens: 1024
messages:
  - role: user
    content: "Extract the booking: Omar Haddad would like a demo."
output_config:
  format:
    type: json_schema
    schema:
      type: object
      properties:
        name: {type: string}
        demo_requested: {type: boolean}
      required: [name, demo_requested]
      additionalProperties: false
YAML
```

**Task.** Send the same request with cURL, using your CLI sign-in for authentication.

**Solution.**

```bash
curl https://api.anthropic.com/v1/messages \
  -H "content-type: application/json" \
  -H "Authorization: Bearer $(ant auth print-credentials --access-token)" \
  -H "anthropic-version: 2026-10-21" \
  -d '{
    "model": "claude-opus-5-6",
    "max_tokens": 1024,
    "messages": [{"role": "user", "content": "Extract the booking: Omar Haddad would like a demo."}],
    "output_config": {"format": {"type": "json_schema", "schema": {
      "type": "object",
      "properties": {"name": {"type": "string"}, "demo_requested": {"type": "boolean"}},
      "required": ["name", "demo_requested"],
      "additionalProperties": false
    }}}
  }'
```

**Marking notes.** The nesting must survive the translation: `output_config` is a top-level sibling of `model`, `max_tokens` and `messages`, and `format` inside it holds `type` and `schema`. This schema is an `object` that lists each property under `required` and sets `additionalProperties` to false.

The cURL version has three headers. The `Authorization` header carries the access token from the CLI sign-in, which `ant auth print-credentials --access-token` supplies. A Developer API key can be sent in place of that token. A workload, a CI job for example, uses a token from Workload Identity Federation instead.

Both commands deliver the JSON in the same place, the text content block of the response. A response that doesn't match the schema is rare but possible. On models later than Claude 5.5, a stop reason can tell you when that has occurred.